**Our Google Cloud project is listed on the Linked accounts page, status "Verification failed". It's on the list, so it counts as linked, yes?**

No. In Anthropic's Verification Portal, **Verification failed** means that the cloud account has not been linked yet, even though you can see it on the **Linked accounts** page. Open the account from that page and click **Retry verification**. This holds for an AWS account or an Azure subscription as well as a Google Cloud project.

You see the entry because the attempt is saved in your browser. It's saved only there until verification succeeds, so other admins in your organization see the project as not linked.